**Seeing inherited and overridden limits together**

Suppose you need both kinds of rate limit for a Claude API workspace: the values it takes from its organization and the overrides stored for the workspace. One request can return both, covering each group that has organization-level limits and is visible to that workspace, whether or not the workspace overrides anything in it. The switch for this is the `include_inherited` query parameter of List Workspace Rate Limits, set to `true`:

```
GET /v1/organizations/workspaces/{workspace_id}/rate_limits?include_inherited=true
```